**Eval cost: how are cache writes priced, and what if the viewer doesn't know my model?**

When cost for a Claude app eval is derived from token usage in the `/claude-api build-eval` workflow, prompt cache writes are priced at 1.25× the model's input rate.

The full report viewer has a built-in price table. For a model that isn't in it, add a `prices` map to `.claude/hillclimb/<flow>/_state.json`, keyed by model id, with input and output prices:

```
prices: {model_id: {in, out}}
```

Replace `model_id` with the id of the missing model. The eval runner itself doesn't compute cost, since `cost_usd` is derived from the `model` and `usage` recorded on each results row.